HTTP 403 is the error that Google Cloud returns on Claude Models on Google Cloud (Anthropic managed) when the caller lacks the IAM permission that the request needs. The permission check runs in Google Cloud's gateway at `claude.googleapis.com`, after the credentials check and before the request is forwarded to Anthropic. Permissions are granted through IAM roles, so give the calling identity a role that includes the missing permission.